**I'm new to administering Claude Enterprise. How do I set up a role for our developers?**

You need to be an Owner, a Primary Owner, or hold a custom role with Identity & Access set to "Can manage." Then:

1. Open Organization settings > Roles and click "Add role."
2. Type a name, such as "Developer."
3. Choose the groups that should receive the role.
4. Toggle capabilities individually, or pick "All capabilities" or "All generally available."
5. Set admin permissions to No access, Can view, or Can manage.
6. Configure connectors as Always allow, Always ask, or Blocked.
7. Select the models the role can use.
8. Click "Save role."

The new custom role applies only to members whose role is set to "Custom."